**Limiting who can reach the gateway with a company account**

Everyone in a Microsoft Entra ID tenant is able to sign in to a newly registered Claude Code application for as long as that application stays unrestricted. An administrator who wants only certain people using the organization's LLM gateway through company-account sign-in (Claude Code v2.1.347 or later) therefore restricts the application in Entra ID. With any identity provider, the step is to assign the Claude Code application to the permitted users or groups.